ZDR, or zero data retention for Claude Code, is a data-handling setting under which Anthropic still stores Security posture attestations made in claude.ai. These attestations record how an organization stands on a security control, and both their fields and their comments (saved written answers) are stored. The setting also leaves the storage period for the fields and any saved comment unshortened, which is equally true of customer-managed encryption keys (CMEK) and a HIPAA-ready Enterprise plan.